**Claude Haiku 4.5 strips earlier thinking; newer models keep it**

Claude Haiku 4.5 strips thinking blocks from earlier turns out of the context. Claude 4.6 and later models do the opposite by default: they keep those earlier thinking blocks and bill them as input. The difference matters on the Claude API when a migration from extended thinking to adaptive thinking includes a model change, as it must for Claude Haiku 4.5, which has only extended thinking.